When agents on a self-hosted Claude Managed Agents server fetch web pages, the operator can put a ceiling on the amount of each page that the model takes in. The ceiling is a token count per fetched page, and it holds for all agents on the server. The setting that defines it is `web_tools.max_content_tokens`, which is added to the server's settings and then applied.